# Worked example: cycles at two granularities in the Claude Code Migration Kit

The Claude Code Migration Kit's prompt `prompts/01-dependency-map.md` requires checking for cycles twice, once among files and once among the target language's crates, packages or modules. A hypothetical five-file project shows why.

Suppose B depends on A, C depends on B, and D and E depend on each other. In the target language, A and C will sit in package P, B in package Q, and D and E in package R.

**File level.** The prompt has the mapping script, and not judgment, compute the migration order topologically, with files lacking in-repo dependencies first. That puts A before B and B before C. The script also finds strongly connected components, groups whose members all reach one another through dependencies. D and E form a component larger than one file, so they are a cycle and migrate as a single batch.

**Package level.** The graph is now condensed to package boundaries. B's dependence on A makes Q depend on P, while C's dependence on B makes P depend on Q. The packages form a cycle even though A, B and C had none. As the prompt puts it, "a clean file graph does not mean a clean partition, and the partition is the level the compiler enforces."

**Reporting.** At the end of the step Claude stops and shows the counts, the file paths and the cycle list at both granularities, here D–E and P–Q, without showing the whole map. Nothing downstream is built until the human signs off. The report ends with an estimate for the gap inventory, the next step, in wall-clock and active-attention minutes derived from the counts.